**Worked example: one query through a data-explorer playground**

The Playground plugin for Claude Code builds single-file HTML explorers, called playgrounds, with controls, a preview and a prompt to copy. Its data-explorer template includes this sample prompt:

> "Write a SQL query that joins orders to users on user_id, filters for orders after 2024-01-01 with total > $50, groups by user, and returns the top 10 users by order count."

Working backward from that sentence shows which of the template's recommended controls a user would touch.

The two filters, on order date and on total, each come from the Add button, which creates a row of dropdowns plus an input in the shape "WHERE column op value". The join type is a dropdown per row offering INNER/LEFT/RIGHT, and aggregation works the same way with COUNT/SUM/AVG. Ranking the users calls for the ordering dropdown and its ASC/DESC toggle. The figure 10 is set on the limit/offset slider, whose example range is a result count of 1–500.

In the preview, the template's example code highlights SQL keywords and single-quoted string literals with these two calls:

```javascript
.replace(/\b(SELECT|FROM|WHERE|JOIN|ON|GROUP BY|ORDER BY|LIMIT)\b/g, '<span class="kw">$1</span>')
.replace(/'[^']*'/g, '<span class="str">$&</span>')
```

The copied text differs from the previewed SQL. The template has Claude write a specification of what to build rather than the raw query, which is why the sample reads as a plain-language request. It also tells Claude to include the schema context, meaning table names and column types, so that the prompt is self-contained.